**Q: I'm wiring Dreams into our backend. I assume I'll get the usual deprecation window before any field changes, right?**

That assumption doesn't hold here. The Claude Dreams API, which runs asynchronous jobs that read a memory store and past sessions and write a reorganized memory store, is in research preview. Its request and response shapes are volatile, and they may change without the deprecation period that applies to stable endpoints. So the fields you send to `POST /v1/dreams` and the fields you read from the returned dream object could both differ later with no such window. The endpoint is also in beta, which is why requests must carry `dreaming-2026-04-21` in the `anthropic-beta` header.